**First week with the Data Analyst plugin here. What should I put in my `/write-query` request to get a better result on the first try?**

The `/write-query` skill in Anthropic's Data Analyst plugin lists four tips for users. Mention your SQL dialect upfront, so the syntax is right immediately. Include the table names if you know them; otherwise Claude will help you find them. Specify whether the query needs to be idempotent, meaning safe to re-run, or is a one-time query. For a recurring query, say whether it should be parameterized for date ranges.